**Q: To make the Claude Office add-in reject unlabeled files, I match on whether a label is present instead of naming a GUID, correct?**

Correct. In `access_policies`, the `exists` operator checks for the presence of a sensitivity label, and `false` means unlabeled. The identifier looks like this:

```json
{ "type": "mip_label_guid", "exists": false }
```

Be aware of its reach on `uploaded_file`, the resource type for files attached to the conversation. There it also matches formats that can't carry a label at all, such as images, CSV and plain text. A `deny` on `file.upload` using this identifier therefore refuses a screenshot too, which can surprise people who weren't told beforehand.